Privilege, confidentiality and configuration are the subjects that the Claude Help Center takes up for people who use Claude in legal work. A reader with questions on any of them can open the "Privacy and legal" collection and look for the article titled "Using Claude for Legal Work: Privilege, Confidentiality, and How to Think About Configuration".